Every morning Tomasz, a backend engineer, opens his monitoring dashboard, selects a block of error text and pastes it into Claude Code. Then he copies the matching ticket from the issue tracker and pastes that too. When Claude needs more detail, he goes back and copies again.

Repeated copying from another tool into chat is the signal to connect an MCP server. The Model Context Protocol (MCP) is an open source standard for AI-tool integrations, and an MCP server gives Claude Code access to a tool, database or API. After Tomasz connects servers for his tracker and his dashboard, Claude can read those systems and act on them directly, and no longer depends on whatever he happened to paste. A remote server is added with `claude mcp add --transport http <name> <url>`. Before connecting, he should verify that he trusts the server, since servers that fetch external content carry prompt injection risk.